A catamaran builder's publish script has a shortcut: if creating a plugin fails because the name exists, it pushes the files as a new version of whatever holds that name.

That can put files into a colleague's plugin. In the Plugins API for Claude Enterprise organizations, the 409 error looks like this:

```json
"details": {
  "error_code": "plugin_name_taken",
  "plugin_id": "plugin_01Hq3vX8kZcN2mB7pR4tY9wL"
}
```

The `plugin_id` names the plugin holding the name in that marketplace, and someone else might have made it. The script should call `GET /v1/organizations/plugins/{plugin_id}` and read `created_by`, which is `null` when no creator is recorded. Uploading versions to it is right only if it is the plugin the script meant to update. If it is not, or if `plugin_id` is absent, the upload needs another name.